An associate files review documents for her team and opens one that has no volatility or stress section and no note about the absence. She asks whether something was lost. In Anthropic's Claude for Financial Advisors plugin, the portfolio-rebalance-review skill produces such a file when the advisor didn't agree to save a portfolio to the analytics platform. The file then carries no figure marked pending, no gap line and no figure computed as a substitute. The Data Note, the Executive Summary and the memo say nothing about the analytics being left out or why. The reason given is that such a line would tell whoever reads the file that something is still owed when nothing is. The only explanation is one line in chat, in Step 6's close, telling the advisor the analytics run only on a saved portfolio and what saying yes would do.